Most factories have one veteran technician who can tell from a machine's sound that it is about to break. Capturing that kind of engineer's instinct in an affordable, quickly deployed AI system, one that monitors machines continuously and writes tailored diagnostics and repair plans when problems show up, was the aim of Idriss Benguezzou and Adam Hnaien in the Built with Opus 4.7 Claude Code hackathon. Their project earned the Best Use of Claude Managed Agents prize and is named ARIA (Adaptive Runtime Intelligence).